A Claude Enterprise organization can list its Plugins through the Claude API without sending any beta header, provided that the request carries `anthropic-version`. Sending the beta header is also allowed. For List Plugins (`GET /v1/organizations/plugins`), that header is:

```
anthropic-beta: ce-plugins-2026-09-01
```

The `anthropic-version` header becomes mandatory when this line is absent. Neither Claude Platform (Claude Console) organizations nor organizations with HIPAA readiness enabled have access to the Plugins API.